The manual agentic loop is the fallback on the Claude API for control that the SDK tool runner (beta) does not expose. In a manual loop your code makes each request, runs the tools and returns their results. Three examples of control that calls for it are a custom transport, request shapes that the SDK cannot build, and per-token streaming on an SDK whose runner does not support it.